**I like to trim systemd units down. Which lines in the Claude Code example runner unit have to stay when the VM uses the Agent Proxy egress rule?**

Keep the `RestrictAddressFamilies` line, the `SystemCall*` lines, and `TemporaryFileSystem=/run:ro`. A self-hosted runner that runs directly on a Linux VM under the nftables egress rule for the self-hosted Agent Proxy (public beta) should be started with Anthropic's example runner unit, the sample systemd unit for the runner, with those lines intact. `TemporaryFileSystem=/run:ro` hides the host's sockets under `/run` from the runner's user. The unit's `PrivateTmp=yes` line does the same for sockets under `/tmp`. The runner unit is separate from `claude-runner-egress.service`, which loads the rule at boot.